**`AnthropicOkHttpClientAsync.fromEnv()`**

`AnthropicOkHttpClientAsync.fromEnv()` creates an `AnthropicClientAsync`, the Anthropic Java SDK client that is asynchronous from the moment it is built. No `async()` call is needed on it: `messages().create(params)` already returns a future.

```java
import com.anthropic.client.AnthropicClientAsync;
import com.anthropic.client.okhttp.AnthropicOkHttpClientAsync;

AnthropicClientAsync client = AnthropicOkHttpClientAsync.fromEnv();
CompletableFuture<Message> message = client.messages().create(params);
```

It supports the same options as the synchronous client. The difference is that most of its methods return `CompletableFuture`s.